**How to create a Managed Agents cloud environment with limited networking in Rust**

This procedure uses the Anthropic Rust SDK to create a cloud environment for Managed Agents, a beta feature of Claude Platform. It assumes an existing SDK client named `client`.

1. Import the three types involved. Managed Agents types sit in the module named after their resource, so all three come from `anthropic::types::beta::environments`.
2. Build the network setting with `BetaLimitedNetworkParams::new()`. If the agent has to reach particular hosts, name them in `.allowed_hosts([...])`.
3. Pass the network setting to `BetaCloudConfigParams::new().networking(network)`, which produces the cloud configuration.
4. Give the environment a name through `EnvironmentCreateParams::new` and attach the configuration with `.config(...)`.
5. Send the request and read `.id` from the response.

```rust
use anthropic::types::beta::environments::{
    BetaCloudConfigParams, BetaLimitedNetworkParams, EnvironmentCreateParams,
};

let network = BetaLimitedNetworkParams::new(); // list the hosts the agent needs in .allowed_hosts([...])
let params = EnvironmentCreateParams::new("my-dev-env")
    .config(BetaCloudConfigParams::new().networking(network));
let environment_id = client.beta().environments().create(params).await?.id;
```

Before placing this code in an application, consider whether it should be code at all. The recommended approach for both environments and agents is to describe them in files kept under version control and sync them with the `ant apply` CLI command. When creation has to happen in Rust, run the snippet during setup and save `environment_id` so that later runs reuse it.